**Q: Some of our customers buy Claude API access from us, and others just use our app. How do I mark the difference when I register them as user profiles?**

Use the `access_type` field when you create the profile, which is the record that attributes Claude API requests to an end customer. A customer that buys API access from you gets `access_type: "passthrough"`. For a customer that uses your product, leave the field out, and it defaults to `application`. With the Python SDK:

```python
# Buys API access from you
reseller_customer = client.user_profiles.create(
    name="Example Corp",
    access_type="passthrough",
)

# Uses your product; access_type defaults to "application"
app_customer = client.user_profiles.create(
    name="Sample Inc",
)
```

The TypeScript SDK method is `client.userProfiles.create`.